**Questions and answers: finding where data belongs in a three-statement template**

These answers describe what the 3-statement-model skill, in the model-builder plugin of Anthropic's anthropics/financial-services repository, tells Claude to do when completing an Income Statement, Balance Sheet and Cash Flow template.

*Why examine the layout before entering numbers?*
The skill gives two reasons: data should land in the correct locations, and existing formulas should stay intact.

*How can input cells be told from formula cells?*
Font color typically distinguishes them. The same row review covers each tab's title at the top, the section headers, the period labels, the headers marking Actuals vs. Estimates, and the row stating units such as $ millions, % or x.

*What do FY2024A and FY2025E mean?*
They are fiscal year labels in which A marks a historical column and E a projected one. Claude is to confirm that columns use this notation and that the two kinds are clearly separated. A typical template projects 5 years beyond its last historical year.

*Which column order is expected?*
Line item labels come leftmost, and historical years precede projection years, with a visual border between the two groups. The order should be consistent on every tab.

*Which assumptions change across the Base, Upside and Downside scenarios?*
The skill's key drivers to sensitize are revenue growth, gross margin, SG&A % (selling, general and administrative expense), DSO/DIO/DPO (days sales, inventory and payables outstanding), CapEx % (capital expenditure), interest rate and tax rate.

*When is `references/sec-filings.md` needed?*
It applies only if the template specifically requires public company data from SEC filings (10-K, 10-Q), and it holds the detailed extraction guidance.